**Design note: an agent definition with three tools removed**

*Product:* Claude Managed Agents, beta `managed-agents-2026-04-01`, called over raw HTTP with cURL. *Model:* `claude-opus-5-6`.

**Goal.** The team wants an agent that keeps the built-in agent toolset except for `bash`, `web_fetch` and `web_search`.

**Where the restriction lives.** Tools are configured at the moment the agent is created. The body of `POST https://api.anthropic.com/v1/agents` carries `tools` at its top level, as a sibling of `name` and `model`. The agent has to exist before any session uses it. A session can override `tools` for itself alone with the `agent_with_overrides` form of its `agent` field, but this design puts the limits on the agent.

**How the subset is expressed.** The design enables the toolset by default and then subtracts. `"enabled": true` goes in `default_config`, the object of toolset-wide defaults, and each unwanted tool gets its own object with `"enabled": false` in `configs`, the array of per-tool overrides. Leaving the agent without `bash` takes one such object: `{ "name": "bash", "enabled": false }`.

**Request.**

```bash
HEADERS=(
  -H "Content-Type: application/json"
  -H "x-api-key: $ANTHROPIC_API_KEY"
  -H "anthropic-version: 2026-10-21"
  -H "anthropic-beta: managed-agents-2026-04-01"
)

curl -X POST https://api.anthropic.com/v1/agents \
  "${HEADERS[@]}" \
  -d '{
    "name": "Restricted Agent",
    "model": "claude-opus-5-6",
    "tools": [
      {
        "type": "agent_toolset_20260401",
        "default_config": { "enabled": true, "permission_policy": { "type": "auto" } },
        "configs": [
          { "name": "bash", "enabled": false },
          { "name": "web_fetch", "enabled": false },
          { "name": "web_search", "enabled": false }
        ]
      }
    ]
  }'
```

**Operational consequence.** Because the permission policy is `auto`, calls to the remaining tools can pause for approval. Runs that no one is watching answer `deny`, and the team never approves every paused call with a blanket `allow`.